**Disk-saving checkouts that block a cloud upload**

To save space on his Mac, Ben works in a clone made with `--shared` and in slim linked worktrees. From both, `claude --cloud` prints `Not uploading this working tree:` instead of uploading his local repository to a Claude Code cloud session.

On macOS, Linux, and WSL, the bundle upload doesn't support starting in any of these:

* a submodule
* a clone made with `git clone --separate-git-dir`, `--shared`, or `--reference`
* a checkout with `core.worktree` set
* a repository that keeps its refs in the reftable format

The fix is to start from the main checkout of a plain `git clone`.

A linked worktree with a sparse checkout fails too, because `git sparse-checkout` writes settings to that worktree's `config.worktree` file. Worktrees Claude Code created with `worktree.sparsePaths` are also refused. Ben should start from the repository's main checkout instead.